Chiamaka's parser crashes when it loops over the reply from her group-membership request. She is a backend developer at a Claude Enterprise organization and had assumed the reply would be a bare list of people.

The List RBAC Group Members endpoint of the Claude API, `GET /v1/organizations/rbac_groups/{rbac_group_id}/members`, returns an object that wraps the list. It has three fields:

- `data` is an array of `RBACGroupMember` objects, one entry per member on the page.
- `has_more` is a boolean that tells whether more results exist in the requested page direction.
- `next_page` is a string or null, and holds the token for requesting the next page.

Her fix is to loop over `data` and to declare `next_page` as nullable in her types. The endpoint belongs to the RBAC Groups API, which only Claude Enterprise organizations can use.